**Checking a machine before building an MCP server in TypeScript**

A developer who knows TypeScript, has worked with LLMs like Claude, and wants to write a Model Context Protocol (MCP) server should first confirm which tool versions are installed. Running `node --version` and `npm --version` verifies Node.js and npm. The Node.js number has to be 24 or above, and the project must use release 2.0.0 or later of the TypeScript MCP SDK. Those two minimums are what the "Build an MCP server" TypeScript quickstart, whose example is a weather server, requires.